To clear `Invalid model parameter` on Claude in Microsoft Foundry, set `model` to your deployment name. The C# and Go SDKs capitalize it as `Model`. Then check in the Foundry portal that the deployment exists and is configured correctly. The Python call below targets a deployment with the custom name `support-bot`:

```python
from anthropic import AnthropicFoundry
from azure.identity import DefaultAzureCredential, get_bearer_token_provider

token_provider = get_bearer_token_provider(
    DefaultAzureCredential(), "https://ai.azure.com/.default"
)

client = AnthropicFoundry(
    resource="example-resource",
    azure_ad_token_provider=token_provider,
)

message = client.messages.create(
    model="support-bot",  # deployment name
    max_tokens=1024,
    messages=[{"role": "user", "content": "Hello!"}],
)
```